Before sending OpenTelemetry traces of Claude Messages API requests, tool uses or Managed Agents sessions anywhere, a developer can look for a familiar vendor among Anthropic's partners. Any platform accepting OTLP (the OpenTelemetry Protocol) works, and 19 are named: Raindrop, Pydantic Logfire, LangSmith, Langfuse, Braintrust, Arize AI, PostHog, Mixpanel, Snowflake, Databricks, Amazon CloudWatch Omni, Sentry, Splunk, New Relic, Honeycomb, Grafana Cloud, Elastic, Dynatrace and Datadog.